**Briefing: mods and MCP servers in Claude Code 2.1.287**

*Summary.* Claude Code 2.1.287 changed two of the ways the tool is extended: plugins and MCP servers.

*Claude Mods.* The release introduced Claude Mods, described in the changelog as "plugins may now modify deeper behavior."

*A built-in mod.* "You should know" shipped in the same version. It runs a side agent that watches the session and flags things that you or Claude might miss. It is for first-party sessions with telemetry on, and this command turns it on:

```
/plugin enable cc-plugin-you-should-know@builtin
```

*URL prompts.* MCP servers, which supply additional tools to Claude Code, gained the ability to show URL prompts if they are on the 2025-11-25 protocol. Signing in is one use. The addition carries a compatibility note: a server that no longer connects after this update should have `"bareElicitationCapability": true` added to its MCP config entry.

*Deferred tools.* The per-server setting `alwaysLoad: false` changed in effect. From 2.1.287 it defers all of that server's tools behind tool search.

*What to check after updating.*

- Confirm that each MCP server still connects, and add `"bareElicitationCapability": true` to the entry of any that does not.
- Note which servers are configured with `alwaysLoad: false`, since every tool they offer is now deferred behind tool search.
- Before enabling "You should know", confirm that the session is first-party and has telemetry on.